Tired of listing subnets one by one, a developer on a telecom support assistant tries to permit a single enormous IPv6 block, a `/30`. The request is rejected.

The Claude Admin API's IP allowlist endpoints (beta, header `admin-ip-allowlist-2026-10-22`) cap how broad a new range can be: `/8` for IPv4 and `/32` for IPv6. A broader one returns 400 `ip_allowlist_range_too_broad`, and `error.details` names the offender in `ip_range`. The fix is to split it into narrower ranges.

Two size limits bound that split:

| Limit | Value | 400 code |
| --- | --- | --- |
| Ranges in the list | 1,000 | `ip_allowlist_too_many_ranges` |
| Added plus removed in one request | 450 | `ip_allowlist_too_many_changes` |

A range or list that already exceeds these limits can stay. Once an over-limit range is removed, though, it can't be added back.